An e-commerce coordinator at a children's clothing retailer looks after the product feed that the shop sends to Pinterest. The shopping ads built on it are underperforming, and she suspects either the feed itself or the way products are grouped and presented. She wants a list of things she can actually fix.

In the Claude marketplace, the Pinterest Ads Optimizer - Automations.app plugin has a skill aimed at this: pinterest-ads-catalog-shopping. It reviews three things, namely Pinterest Catalogs, product groups and Shopping ads, looking for practical feed or merchandising fixes. That covers both of her suspicions.

She picks "Add to Claude" on the plugin's listing and uses pinterest-ads-catalog-shopping for the review. The plugin's 12 Pinterest Ads skills, this one included, are read-only.